**Does having a zero data retention arrangement let us skip the EFS testing window?**

It doesn't. A Legacy Zero Data Retention (ZDR) arrangement gives no exemption when you set up an Enterprise Frontier Safeguards (EFS) workspace on Claude Models on Google Cloud (Anthropic managed). EFS is in beta. Before the workspace's bucket selection takes effect, its Sealed Safety Data might go to Anthropic-managed storage, and that holds for Legacy ZDR organizations too.

Follow the same rule as everyone else and send the workspace only test requests without sensitive data. That period lasts until 10 minutes after the first new object arrives under `safeguards-data/slab/` in your organization's folder of the bucket. When another workspace already sends data to the same bucket, new objects aren't evidence, so ask your Anthropic account team before real traffic begins.